Project information often sits in more than one place, say a CSV tracker and a text file of meeting notes. Handing both to the Claude app can produce a single multi-sheet Excel workbook that combines them. Nothing in the result is locked, since the formulas are live. Edit a figure in Excel and the calculations that depend on it follow, and add new data and it picks up the existing formatting rules. Claude does this merging through file creation, its ability to build files directly.